**`design-space-explore` and simulation**

`design-space-explore`, a skill in Anthropic's claude-for-manufacturing plugin, does not run simulation. It produces design variants and the variant manifest that describes them. An analysis tool or a person then evaluates each variant and returns results, which the `trade-study-report` skill consumes. This boundary is the reason the manifest's `analysis_results` field is optional, and the reason it lives on the variant row rather than in a separate payload.